An error handler at an energy utility crashes on a response it never expected: a conflict status with no code explaining it. The developer was publishing an outage-summary add-on for Claude and sees no existing entry with that name.

The Plugins API for Claude Enterprise organizations defines this case. A `409` without an `error_code` from `POST /v1/organizations/plugins` has two possible causes. Another upload using the same name and the same marketplace may be in progress, or the name may be held by a plugin that the API does not list, which explains an empty search.

The handler should retry with backoff, waiting longer between attempts. If the `409` continues for more than a few minutes, it should stop retrying, and the developer should change `name` in the manifest and upload under that new name.